**Skills request is throwing an API error. Where do I look?**

The Skills Cookbook guide, `skills/CLAUDE.md` in anthropics/claude-cookbooks, lists five checks. First, confirm that `anthropic.__version__` is `2.0.0` or later:

```bash
python -c "import anthropic; print(f'SDK Version: {anthropic.__version__}')"
```

Second, verify that the beta headers are passed per-request, which the guide does through the `betas` parameter of `client.beta.messages.create()`. Third, make sure the code_execution tool is included, since the guide marks it as required. Fourth, inspect the response structure with `print(response)`. Finally, look for error details in `response.stop_reason`.